The `text` output format, the default for a non-interactive Claude Code run (`claude -p`), prints each turn's result when background work starts additional turns. This differs from the `result` field in `json` output, which contains only the last turn's text. Before Claude Code v2.1.295, `text` output also printed only the last turn's result.